The owner of an online jewelry shop is planning a spoken promo of about 36 seconds in three acts and wants to know what it will cost before she starts. QuickDesign's UGC video pipeline document, in the anthropics/claude-plugins-community repository, gives estimates for two styles. The angle-cut style uses edited reference images, made with nano-banana-2, to show the presenter from new angles. It takes 3 Seedance 2.0 reference-to-video (R2V) calls plus 2 image edits and comes to about 1500 credits. The single-ref style reuses the same original image for every segment, so it needs 3 R2V calls and no image edits, for about 1450 credits. Both figures are approximate. Edit prices depend on resolution, at about 12 credits for 1K, 24 for 2K and 48 for 4K, and the pipeline calls for 4K when a video integrates a product whose detail matters.